**Q: Every Bedrock call in our codebase goes through InvokeModel. Would adding Claude Haiku 4.5 force us onto some other API?**

No. Claude Haiku 4.5 is offered on Amazon Bedrock's `bedrock-runtime` endpoint, which is the endpoint for the InvokeModel and Converse APIs, so code written against either one can reach the model. Model IDs on that endpoint follow the Bedrock style, and for Claude Haiku 4.5 the ID is:

```
global.anthropic.claude-haiku-4-5-20251001-v1:0
```

That string differs from `claude-haiku-4-5-20251001`, the ID the Claude API uses for the same model. One thing to weigh before adding it: Claude Haiku 4.5 is a legacy model. It is still active, but Claude Haiku 5.5 is the current Haiku model, and Anthropic suggests considering a move to it.